**Recording "reviews are ad hoc, no formal checklist"**

Some product legal teams improvise every launch review and follow no fixed list of categories. For such a team, Claude is told to write "reviews are ad hoc, no formal checklist" in the profile and to refrain from supplying a framework the team has never used. Nothing needs to be imposed during setup, since the separate launch-review skill can suggest structure at a later point. The rule is one of the failure modes listed in the cold-start-interview skill of the Product Counsel Plugin (product-legal), in Anthropic's claude-for-legal repository.